**`http://localhost:*/callback` as a registered redirect URI**

`http://localhost:*/callback` shows the two allowances that Claude Platform OAuth (beta) makes for local development. The asterisk in the port position matches any port, and the URI may use HTTP because its host is `localhost`; `127.0.0.1` and `[::1]` qualify too. Every other redirect URI has to use HTTPS and exactly match a URI registered on the app, with no wildcard or prefix matching.